**I mostly use Claude on my phone, and I'm new to connectors. Will it be able to get at my personal Outlook mail and OneDrive there?**

Yes, after a setup step on the web. Anthropic's changelog describes the order: first, in Claude on the web, add the Microsoft 365 connector in Connectors and choose Personal account. That option is for your own Outlook.com, Hotmail, Live, or MSN account, and it links Outlook and OneDrive. After that, the connector works in Claude for iOS and in Claude for Android too. You need to be on the Free, Pro, Max, or Ultra plan, because Team and Enterprise plans aren't shown the personal account option.